An office administrator knows the company's Google Drive by heart: which folder holds roadmaps, how files are named, which copy is final. He wants to write that knowledge down so Claude can search the Drive efficiently.

The sample Skill in the research-agent example of Anthropic's "Skills explained" guide (March 5, 2026) does this for a fictional firm, Meridian Tech. A Skill is a folder of instructions Claude loads when relevant. This one lists top-level folders such as `/Product/` and `/Research/`, gives the naming format `YYYY-MM-DD_DocumentName_vX`, and sets search rules:

```markdown
## Search Best Practices

1. **Start broad, then filter** - Use folder context + keywords
2. **Target document owners** - Sales materials from Sales/, not root
3. **Check recency** - Prioritize documents from last 6 months for current strategy
4. **Look for "source of truth"** - Files with `_FINAL`, `_APPROVED`, or in `/Archives/Official/`
```

He can follow the same outline using his own folders and conventions.